**@zoom/videosdk-react alongside the core @zoom/videosdk**

`@zoom/videosdk-react` is designed to work alongside the core `@zoom/videosdk` package, so one app can use both. Its hooks, such as `useSession` and `useSessionUsers`, cover common patterns. For advanced features the app reaches the underlying client through `ZoomVideo.createClient()`, which provides objects such as the chat client and the recording client.

```tsx
import ZoomVideo from '@zoom/videosdk';
import { useSession, useSessionUsers } from '@zoom/videosdk-react';

const { isInSession } = useSession(topic, token, userName);
const participants = useSessionUsers();

const client = ZoomVideo.createClient();
const chatClient = client.getChatClient();
const recordingClient = client.getRecordingClient();
```